**One chatbot program for many servers**

A freelance developer named Tobias edits a hard-coded line in his chatbot every time he tries a different tool server. The TypeScript client in the Model Context Protocol (MCP) tutorial "Build an MCP client" avoids this, because its `main()` function reads the server's start command from the command line.

```typescript
if (process.argv.length < 3) {
  console.error("Usage: node build/index.js <server_command> [args...]");
  process.exitCode = 1;
  return;
}
```

When no command is given, the program prints that usage line and sets exit code 1. Otherwise it creates an `MCPClient` and passes the remaining arguments along:

```typescript
await mcpClient.connectToServer(process.argv.slice(2));
```

After connecting, `main()` checks for `ANTHROPIC_API_KEY`, runs the interactive `chatLoop()` if the key is present, and calls `cleanup()` in a `finally` block to close the connection. Tobias now switches servers by typing a different command.